**How many risks should an AI impact assessment from the aia-generation skill list? I assumed a longer list looks more thorough.**

A longer list is not the goal. The aia-generation skill, which runs AI impact assessments in the ai-governance-legal plugin of Anthropic's claude-for-legal repository, tells Claude to "Aim for 2-5 real risks, not 12 padded ones." What makes a risk real is that it is specific and tied to the design of the system being assessed. The skill applies the same standard here as the PIA (privacy impact assessment) skill does. An entry that could be pasted into the assessment of any AI system fails that test, so a short list describing how this particular system could go wrong is preferred.